Histograms and violin plots are two of the quality control visualizations explained in the scverse guidelines of the single-cell-rna-qc skill in Anthropic's bio-research plugin. In a histogram, a bimodal distribution may indicate mixed cell types or quality issues, and a sharp cutoff may indicate prior filtering or technical artifacts. Long tails are common for count depth (total counts per cell), and filtering by Median Absolute Deviation (MAD) handles them. A violin plot shows distribution shape and density. Its median (line) and mean (diamond) should be similar for symmetric distributions, and a wide distribution suggests high heterogeneity.